A corporate lawyer preparing a robotics company for an eventual sale wonders which part of its engineers' employment contracts deserves the closest attention. The ip-clause-review skill, in the ip-legal plugin of Anthropic's anthropics/claude-for-legal repository, takes a position: IP ownership and assignment are the highest-stakes clauses in most agreements, because they are hard to fix later. According to the skill, a failure to get a clean assignment in an employment or consulting agreement surfaces in M&A (mergers and acquisitions) diligence, in financing and in litigation, sometimes years after the agreement was signed. The skill draws a rule for its memo from this. If assignment language is weak or missing in a document that should have it, Claude is to flag the problem loudly at the top of the memo, "not buried as one line item among many." She should look there first.